**Four inputs, three workers**

Four stakeholder descriptions share a pool of three worker threads in the parallelization example of the Claude Cookbook notebook "Basic workflows", dated December 19, 2024. The call supplies only a prompt and the `stakeholders` list:

```python
impact_results = parallel(
    """Analyze how market changes will impact this stakeholder group.
    Provide specific impacts and recommended actions.
    Format with clear sections and priorities.""",
    stakeholders,
)
```

The number three comes from the default in the sample (non-production) Python function's signature, `n_workers: int = 3`, which `parallel()` hands to `ThreadPoolExecutor(max_workers=n_workers)` from `concurrent.futures`.